**Q: I'm new to this and my project uses an older MCP SDK. Did the tiering system break anything, or force SDKs to get classified?**

It broke nothing. The SDK tiering system proposed in SEP-1730, a Model Context Protocol (MCP) proposal created on 2025-10-29, was a new classification scheme that sorts SDKs into three tiers of support, and it introduced no breaking changes. Existing MCP SDKs continue to function.

Classification was opt-in initially, and existing SDKs were given a grace period to achieve tier status. Note the word "initially": SEP-1730 has Final status and is preserved as a historical record, so it does not reflect changes made to the protocol afterward. For authoritative requirements, check the current MCP specification and its changelog.